The IT administrator for a design agency has scripts that manage the company's Claude organization. He wants those scripts to run without a stored key, and he wants each automated job to hold only the permissions it actually needs.

Workload Identity Federation (WIF) on the Claude Platform supports both aims. WIF, which replaces static API keys with short-lived, scoped credentials issued at request time, is compatible with the Admin API, the interface for organization management. His management scripts can therefore authenticate through WIF as other workloads do. For permissions, he can use federation rules, which bind an external identity to a service account. These rules can be configured for least-privilege access through fine-grained scopes, keeping each job's access to what its task requires.